A workshop instructor wants to add a small demonstration script to a clone of anthropics/anthropic-sdk-ruby, the Anthropic SDK for Ruby, and try it for real before class. Most of that SDK is generated code, so he needs a place where his file is safe.

The `examples/` directory is that place. The generator does not modify its files, and they can be freely edited or added to. An example script begins like this, loading the library from the repository's own `lib` folder:

```ruby
#!/usr/bin/env ruby
# frozen_string_literal: true

require_relative "../lib/anthropic"

# ...
```

He then makes the file executable and runs it against his API, replacing `<your-example>` with the script's name:

```bash
$ chmod +x './examples/<your-example>.rb'

# run the example against your api
$ ruby './examples/<your-example>.rb'
```